**Who decides `rm -rf "$DIR"/*` in Claude Code**

A command like `rm -rf "$DIR"/*` has a target that Claude Code can't verify before it runs, so it falls under the critical-path check for dangerous removals. Usually your permission mode determines by default whether such a removal is prompted or denied, and some modes let an ask rule or a `PermissionRequest` hook change the result. There is one more possible decider. In certain `auto` mode sessions, some of these uncheckable `rm` commands can be approved or blocked by the auto mode classifier, the model that reviews actions instead of you.